PHI, or protected health information, decides whether an organization can have Enterprise Frontier Safeguards (EFS) on Claude Platform: one that processes PHI doesn't get EFS. Confirming the opposite has a cost as well, since it rules out HIPAA readiness for that organization. If the Verification Portal creates or links another organization for customer use, the remaining setup steps happen in that one. If the company's organization processes PHI and the portal offers no other, the company stops and asks its account team.